**Langfuse Observability for Claude Code only reports token counts, right?**

No, token usage is one of four areas that the plugin's Claude marketplace listing names. According to the listing, the Langfuse Observability plugin gives visibility into model calls, token usage, latency and agent execution flow. A token count alone would therefore understate what it is described as covering.

That visibility comes from tracing. The listing says the plugin instruments Claude Code sessions with OpenTelemetry-compatible tracing and sends the resulting trace data to Langfuse.